A market-research startup has two Claude integrations: a survey summarizer that sends requests to the Messages API, and a research agent built on Claude Managed Agents. The developer wants both on Claude Sonnet 5.6 and has drafted one shared task list from the Claude Sonnet 5.6 migration guide.

That list fits only half of the work. The migration guide is about Messages API code, so it applies to the summarizer. There the developer sets the model ID to `claude-sonnet-5-6` on the Claude API and follows the request rules for Claude Sonnet 5.6, such as omitting `temperature`, `top_p`, and `top_k` and using a tool choice of `auto` or `none`.

Claude Managed Agents has separate steps for moving an agent to a new model, and the research agent follows those. The plan becomes two tracks, with the migration checklist tracking the summarizer's changes.